**Getting the ID of a plugin's first version**

Right after creating a plugin, a release pipeline needs the ID of the build it just uploaded, since that build is now the served version and later steps check its scan and pin to it. No extra lookup is required. The create call in the Claude Enterprise Plugins API, `POST /v1/organizations/plugins`, targets the library marketplace unless `marketplace_id` names another one, and its response supplies the ID in `latest_version_id`.